**Q: I saw a Telegram plugin listed for Claude Code. What does it actually do?**

It lets you talk to your Claude Code session through a Telegram bot. The plugin, `telegram@claude-plugins-official`, is one of Anthropic's channel plugins in the anthropics/claude-plugins-official repository on GitHub, alongside the Discord, fakechat and iMessage plugins. It works through an MCP server, a process that supplies tools to Claude. That server logs into Telegram as a bot. When you send the bot a message, the server forwards it to your Claude Code session. In the other direction, the server gives Claude tools to reply in the chat, to react to a message, and to edit messages.